A strategy director receiving a landscape report wants a checklist to confirm nothing major was skipped, including rivals that hit a different target but aim for the same result in patients.

The asset-comps synthesis phase in the anthropics/life-sciences GitHub repository requires eight sections: the bottom line; the main rivals against the subject asset (the drug being mapped) as one table; standard-of-care baseline context, meaning what current treatment achieves; adjacent targets, which are different targets with the same clinical outcome; a temporal projection of the landscape at expected launch; combination threat analysis; withdrawn or failed programs with their lessons; and gaps. If no withdrawn programs or gaps were found, the map says so.

Each program is described once, in the section where it matters most. Elsewhere it is referred to by name, with only the point that section adds, so the director finds one full account per drug.